**Federated agent access destinations and how each enforces the token**

Federated agent access in Claude Tag connects Claude to four kinds of destination, and each enforces the identity token (a signed JWT naming your organization and agent) in its own way. A gateway you run verifies the token itself. An AWS role pins the token's values in its trust policy. A Google Cloud identity pins them in an attribute condition. An authorization server accepts the token as a JWT bearer grant.